**Testing an MCP tunnel when you have no MCP server yet**

A Claude Platform MCP tunnel (research preview) needs a running MCP server to route to. If none is available, a few lines of Python suffice: import with `from mcp.server import MCPServer`, create `mcp = MCPServer("hello-server")`, decorate a function with `@mcp.tool()`, and call `mcp.run(transport="streamable-http", host="0.0.0.0", port=9000, stateless_http=True)`. Save the script as `hello_server.py` in `mcp-tunnel/` and append it under `services:` in the compose file as `hello-mcp`:

```yaml
  hello-mcp:
    image: python:3.13-slim
    working_dir: /app
    volumes:
      - ./hello_server.py:/app/hello_server.py:ro
    command: sh -c "pip install --quiet mcp && python hello_server.py"
    restart: unless-stopped
```